**I uploaded my custom skill ZIP to Claude. Is it active now, or is there a switch somewhere?**

There is a switch, and you should turn the skill on before testing it. On the web, open your skills list in claude.ai at claude.ai/customize/skills/yours. In the Claude desktop app, select **Customize** in the sidebar and then **Skills**. Some desktop sidebars show **Plugins** in that spot, so select **Plugins** if that's what yours has. Find the skill you uploaded and turn it on. A custom skill is a folder of instructions in a `SKILL.md` file that Claude loads when a task matches the skill's description, so once it's enabled, your next step is to send a request that fits that description.